**Q: Our team just started looking at Claude Cowork and, honestly, none of us knows what to do first. I assume we're not the only ones?**

Your assumption is right. In its guide "Deploying Claude across your organization," Anthropic says the question it hears most often from new teams exploring Claude Cowork is some version of "where do I even start?" The most useful answer Anthropic says it has found is to think of adoption as a ladder. Its suggested ladder has five levels, from Level 0, where you connect Slack or Drive and ask questions in chat, up to Level 4, where each department runs its own plugin. Each rung builds on the previous one.